**Q: What actually is a Claude plugin? Is it just another name for an MCP server?**

No. A Claude plugin is a folder that packages skills, MCP connectors, commands, and agents, in any combination, so that people add all of them together. An MCP connector is only one of the things it can hold.

If your product has a remote MCP server, you can build the plugin around it. Anthropic's example `expense-reports` plugin does this, pairing a connector with a skill that tells Claude how to file an expense with the connector's tools. A server isn't required, though. A plugin that contains only a skill, which is a set of instructions telling Claude when and how to do a task, is a complete plugin.